Giving a colleague the `workspace_developer` role in a Claude Platform workspace takes three values: the `wrkspc_` ID, passed first without a keyword, then the person's `user_id` and the `workspace_role`. You can confirm the outcome by reading those last two fields from the response. With Admin API credentials in the environment, the Anthropic Python SDK does this through `client.organization.workspaces.members.add`:

```python
client = anthropic.Anthropic()
added = client.organization.workspaces.members.add(
    "wrkspc_01JwQvzr7rXLA5AGx3HKfFUJ",
    user_id="user_01WxYzAbCdEfGhJkMnPqRsTu",
    workspace_role="workspace_developer",
)
print(added.user_id, added.workspace_role)
```